**Asynchronous removal of Code Artifact content**

Content removal for a deleted Code Artifact in Anthropic's Compliance API finishes asynchronously, separately from the response to the request. Status 200 tells the caller that deletion has been initiated and that the Artifact is claimed. The request in question deletes the Artifact and all its versions permanently, with no undo:

```
DELETE /v1/compliance/apps/code/artifacts/{artifact_id}
```

Its name in the API's Code section is Delete Code Artifact.